`completed`, as the `status` of a `tool_result` block on the Claude Messages API, says that the tool call has ended. A block with neither `status` nor `is_error` means the same thing. The value belongs to async tools (Claude Opus 4.8 and newer models), where it can close a call that was first answered with `status: "running"`. It can also sit on the first result of any tool that your application runs, and such a call doesn't need the wait tool. A block can't have both `status` and `is_error`, even `is_error: false`.